**Q: I need to switch a subagent's `write` tool to `always_ask` in a multiagent session that already exists. Will a session tools update do it?**

It won't. In a Claude Managed Agents (beta) multiagent session, a session tools update does not change the other agents' enabled tools or permission policies. For those changes, update each agent and then start a new session.

Web domain lists do carry over. New `allowed_domains` (java, php: `allowedDomains`; csharp, go: `AllowedDomains`) and `blocked_domains` (java, php: `blockedDomains`; csharp, go: `BlockedDomains`) lists on the web tools of the agent the session runs also apply to every other agent, from each agent's next turn. The session must be `idle` for that update, which replaces the whole `tools` array.